**Q: Odd one. A contractor belongs to two Claude organizations, ours with the HIPAA configuration and another one. She switched over to the other organization in Claude Desktop and things are still restricted. Is something stuck on her account?**

Have her restart Claude Desktop. After Claude Desktop has run under the HIPAA configuration, the Claude Enterprise organization setting that restricts features in products such as Cowork (local mode), the app keeps some restrictions until it restarts. That holds whichever organization the member switches to, so changing organizations is not enough. Quitting Claude Desktop and opening it again is the fix for restrictions that remain after a switch.